A person running Claude Code interactively through a third-party provider, or with telemetry switched off, and with no permission mode configured, got a new starting mode in release 2.1.283 on September 25, 2026: those sessions began in auto mode. Anyone who wanted a different mode at startup could set `permissions.defaultMode`, which continued to take precedence. Three days later, 2.1.284 widened the auto mode default to interactive terminal and VS Code sessions on all plans and providers.